# Included servers and other options: a comparison across the productivity plugin's connectors

CONNECTORS.md, in the productivity plugin of Anthropic's `anthropics/knowledge-work-plugins` repository, sorts tools into two groups for each category. "Included servers" are the MCP servers (tool connections) that come with the plugin, and "Other options" are further products named for the same category. Each category also has a placeholder beginning with `~~`, which plugin files use in place of a product name.

**Project tracker (`~~project tracker`)** has the longest list. Five servers are included: Asana, Linear, Atlassian (Jira/Confluence), monday.com and ClickUp. Shortcut, Basecamp and Wrike are named as other options. It is the only category with more than one included server.

**Knowledge base (`~~knowledge base`)** has one included server, Notion, and three other options: Confluence, Guru and Coda.

**Chat (`~~chat`)** also has one included server, Slack. Microsoft Teams and Discord are its two other options.

**Email (`~~email`), calendar (`~~calendar`) and office suite (`~~office suite`)** share a single included server, Microsoft 365. For these three categories the file lists no other options.

Two patterns stand out when the categories are compared. Microsoft 365 is the one included server that appears under several categories, while Slack and Notion each appear under one. Confluence is named in two places: within the included Atlassian (Jira/Confluence) server under project tracker, and as an alternative to Notion under knowledge base. Microsoft Teams, despite the shared company name, is listed as a chat alternative and not among the included servers.